**Q: I'm writing my first handler for the Claude API memory tool. What does the request look like when Claude wants to save a new file, and what do I send back?**

Claude sends the `create` command, which carries two fields besides `command`: `path` says where the file goes, and `file_text` holds its contents. The memory tool (`memory_20250818`) is client-side, meaning Claude only requests the operation in a `tool_use` block and your application writes the file.

```json
{
  "command": "create",
  "path": "/memories/notes.txt",
  "file_text": "Meeting notes:\n- Discussed project timeline\n"
}
```

After the write succeeds, reply with a `tool_result` block containing the recommended string `"File created successfully at: {path}"`. For this request, that becomes `File created successfully at: /memories/notes.txt`. Claude reads whatever text the result holds, so you may change the wording if your application needs to.